To tell whether Anthropic has verified the identity of a plugin's developer, a user of the Claude plugin marketplace can look at the developer tier shown on the listing. A tier of Verified marks plugins from developers whose identity Anthropic has verified. One plugin listed with that tier is Resend, which supplies agent skills for email work with the Resend platform and includes the Resend MCP server.